An administrator asking what `Get*` and `List*` leave unreadable on Claude Platform on AWS gets a short answer. With `AnthropicLimitedAccess`, `AnthropicInferenceAccess` or `AnthropicReadOnlyAccess` attached, all API resources become readable apart from one group, the resources under Safety Cases. Tighter reads call for swapping the managed policy for a custom one that enumerates just the required actions, such as `aws-external-anthropic:GetModel` and `aws-external-anthropic:ListModels` for a principal whose only reads are model lookups.